**Q: If a dynamic workflow run in Claude Managed Agents ends without an error, can I mark the job successful?**

**A:** No. In Managed Agents (beta), a run that ends without an error can mean several things, so branch on `result.type` in `workflow_run.status_ended` before anything else. `completed` says the workflow finished, but not that its work passed. `stopped` says the agent stopped the run or the session was archived, and the event doesn't say which. `error` says the run couldn't finish. More values can be added, so keep a fallback branch. This Python example takes the event as a dict:

```python
def describe_end(event):
    kind = event["result"]["type"]
    if kind == "completed":
        return "finished; work not yet judged"
    if kind == "stopped":
        return "stopped by the agent, or session archived"
    if kind == "error":
        return "could not finish"
    return "ended some other way"
```